# The top level of a Claude Approvals policy file

Claude Approvals reads `.claude/approvals.yml` to learn who has to approve a pull request and when Claude may approve it. Six keys can appear at the top level of that file, and two of them are mandatory. `version` is the schema version, written as the bare number `1`. `rules` is the list of rules, and the order in which you write them doesn't matter.

Of the four optional keys, `locals` is a map of names to values that you want to reuse. The other three give settings that each rule takes from the file unless the rule sets its own value.

**`mode`** is `enforce` by default. With `observe`, Approvals shows what the rules would decide, and the setting applies to every rule in the file. Only an enforced rule applies to or covers a changed file.

**`nested`** governs how rules behave when subdirectories have policy files of their own. The default is `overwrite`. A rule marked `inherit` stays in force under the policy files below. A rule marked `bypass` that has a `verdict` (the map saying what Claude does and who has to approve) applies in place of those files' rules and of this file's `overwrite` rules.

**`run`** is `sequential` by default or `parallel`. It decides whether a rule's own classifiers, such as `claude/code_review`, start in turn or together.

```yaml
version: 1
mode: observe
nested: inherit
run: parallel
rules:
  - purpose: "Every change takes one person."
    paths: ["**"]
    verdict: { claude: comments, seats: 1 }
```

The single rule here sets none of the three keys, so it observes, inherits, and runs in parallel.